**If I switch Claude to Auto mode, does it still check with me before an email goes out from my Gmail?**

Not necessarily. In Auto mode, Claude can send, reply to, and forward emails through the Gmail connector without asking you first. There are two exceptions: an automated check flags the action as risky, or your organization requires approval. That automated check can miss risky actions, so it does not guarantee that you will be prompted when it matters. If you want to approve the sends, replies, and forwards yourself, use Manual. Outside Auto mode, Claude asks before each of these actions by default.